# Incident review: one thinking setting shared across three Claude models

**Summary.** A document-analysis service built every Claude API request from one helper, which always added extended thinking, the mode in which the developer fixes the thinking budget: `thinking: {type: "enabled", budget_tokens: N}`. The service routed traffic to Claude Opus 4.5, Claude Sonnet 4.6 and, after a deploy, Claude Opus 5.6.

**What broke.** Every request on the new Claude Opus 5.6 route failed with a 400 error. Claude 4.7 and later models reject `budget_tokens` (spelled `budgetTokens` in Java and PHP, `BudgetTokens` in C# and Go). The other two routes kept working, which is why the helper's tests passed.

**The fix that was rejected.** Someone proposed switching the helper to adaptive thinking for everything. Adaptive thinking lets Claude determine when and how much to think, but Claude 4.5 and earlier models don't offer it. Extended thinking is the only kind they support, so the Claude Opus 4.5 route must retain its budget until it is migrated to a more recent model.

**The fix that shipped.** The helper now branches by model:

- **Claude Opus 5.6:** `thinking: {type: "adaptive"}`, with no budget. Dropping the `thinking` field would also have worked, because it can be omitted on models where thinking is always on or on by default, and thinking is on for Claude 5 and later models when the field is absent.
- **Claude Sonnet 4.6:** unchanged for now. The API accepts extended thinking on Claude Opus 4.6, Claude Sonnet 4.6 and Claude Mythos Preview, although it is deprecated on the Claude 4.6 models.
- **Claude Opus 4.5:** unchanged.

**Follow-up.** The team will trial adaptive thinking on Claude Sonnet 4.6, since it reliably outperforms extended thinking in Anthropic's evaluations. On that model the field has to be set explicitly, because omitting it leaves thinking off.